Concentric AI Semantic DLP (data loss prevention) gives organizations visibility into the AI tools employees use, including shadow AI. Through its integration with the Claude Compliance API, it captures every prompt, response, and attachment, including historical activity across Claude's browser and desktop apps. The aims are to strengthen governance, accelerate investigations, and demonstrate compliance. The Compliance API provides conversation content for Claude Enterprise, but prompts and model responses are not available through it for Claude Platform.